`context.WithTimeout` produces a context whose deadline, once passed to an Anthropic Go SDK method, covers the request and all of its retries. The clock doesn't start over when the SDK tries again. A limit for each retry is a separate setting, `option.WithRequestTimeout()`. This call allows 5 minutes overall and 20 seconds per attempt:

```go
ctx, cancel := context.WithTimeout(context.Background(), 5*time.Minute)
defer cancel()

message, err := client.Messages.New(
	ctx,
	anthropic.MessageNewParams{
		MaxTokens: 1024,
		Messages: []anthropic.MessageParam{
			anthropic.NewUserMessage(anthropic.NewTextBlock("Name three prime numbers.")),
		},
		Model: anthropic.ModelClaudeOpus5_6,
	},
	option.WithRequestTimeout(20*time.Second),
)
```